Priya, a product manager for a sales-assistant app, is building a migration timeline. A Model Context Protocol (MCP) feature that the app uses is being retired, and she counted twelve months forward from the date on the proposal.

She started from the wrong date. SEP-2596, the MCP feature lifecycle policy created 2026-04-17, measures the twelve-month deprecation window from the release of the specification revision, not from the date of the SEP (the proposal that deprecates the feature). The deprecation takes effect only when that revision is released. The reason is observability: SDK authors and implementers already track revision releases, so the window runs on a clock they watch anyway.

Priya should find the release date of the revision in which the deprecation takes effect and add twelve months. That gives the normal earliest removal, and Core Maintainers may wait longer.